`experimental-claude-tag-2026-10-21` is the beta header that belongs to the Claude Tag API on Claude Platform. An organization that wants to drive Claude Tag settings from scripts or from Terraform must be a Claude Enterprise organization, because no other kind has access. The interface identified by that header, the Claude Tag API, is still a beta feature.